**Once my MCP server gets into one of Anthropic's directories, is it approved for good?**

No. The Anthropic Software Directory Policy calls for both an initial review and ongoing reviews. It covers what it calls "Software": Model Context Protocol (MCP) servers, Skill folders, plugins, apps, and other software, containers, or data that work within Claude. Users find these through directories, repositories, surfaces, or similar offerings, which the policy groups together as "Directories."

Anthropic checks submissions for safety, security, and compatibility with Anthropic Services and other Software. It may require you to address compliance issues before your server can stay listed. Your server also has to keep meeting the requirements as they change, so a later policy update applies to Software that is already in a Directory.